`mode` is an optional parameter of `claude://code/new`, the link that opens the Claude Code new-session composer in the Claude mobile apps for iOS and Android. It pre-selects the session mode and accepts two values, `plan` or `code`. If the requested mode isn't available on the user's plan, the parameter is ignored. The link requires Claude Code access on the account.

```
claude://code/new?mode=plan
```